A company that wants any of its people to automate their own work with AI agents, running on Claude if a team so chooses, is the case that Gumloop's Claude Marketplace listing describes. The listing states that Gumloop "lets anyone at a company build and use agents to automate their work," and it presents Claude as a model that teams can select for those agents.